Marketplace auto-update is one way for a Claude Code bundle plugin, a plugin that gathers a set of others as dependencies, to deliver later additions. The maintainer publishes a new bundle version that includes the extra dependency. Where the marketplace doesn't auto-update by default, users can turn auto-update on for it. The next auto-update moves the bundle to the new version and installs the added dependency. That install requires Claude Code v2.1.319 or later.